A quality assurance tester worries that a claims import may have dropped rows, left key fields empty, or kept service lines whose parent claim went missing. The fraud-detection skill in Anthropic's anthropics/healthcare repository addresses these with `validate.sql`, a per-payer script that its LOAD-CLAIMS.md guide has Claude run after the converter loads the data. It covers four kinds of checks. The first compares row counts with the payer's raw data. The second measures the null rate for each required column: `claim_id`, `billing_npi`, `hcpcs`, `dos_from` and `allowed_amount`. The third applies format checks to `billing_npi` and `hcpcs`. The fourth is referential and confirms that every `claim_lines.claim_id` exists in `claims`, which catches line rows without a matching claim. Claude reports the counts and any validation failures.